On her third day at a nonprofit, a new grants coordinator can't log in to a shared tool and also has a question about benefits. She isn't sure whether either matter belongs with her boss.

A plan produced by the `/onboarding` skill in Anthropic's HR plugin (anthropics/knowledge-work-plugins) includes a Key Contacts table for this. The template lists four people and what each is for:

```markdown
### Key Contacts
| Person | Role | For What |
|---|---|---|
| [Manager] | Manager | Day-to-day guidance |
| [Buddy] | Onboarding Buddy | Questions, culture, navigation |
| [IT Contact] | IT | Tool access, equipment |
| [HR Contact] | HR | Benefits, policies |
```

Reading across the rows, the coordinator takes her login trouble to the IT contact and her benefits question to the HR contact. Her manager covers day-to-day guidance, while the onboarding buddy handles general questions, culture and finding her way around.